The API trigger of a Claude Code cloud scheduled task (research preview) can drive alert triage. When an error threshold is crossed, a monitoring tool calls the task's endpoint and passes the alert body as `text`. The task's prompt tells Claude to investigate the alert in the fire payload, meaning the data sent with that call. Claude pulls the stack trace, correlates it with recent commits in the repository, and opens a draft pull request containing a proposed fix and a link back to the alert, which on-call then reviews.